Tucked inside a school timetabling tool is a raw HTTP call to a Claude API path that the Anthropic PHP SDK has no method for. It carries its own copy of the credentials and gives up on the first network hiccup, while the tool's other Claude calls are retried by the SDK.

`$client->request` fits this case. It sends a request to an undocumented endpoint and keeps authentication, retries and the client's other features:

```php
$client = new Client();

$response = $client->request(
    method: 'post',
    path: '/undocumented/endpoint',
    query: ['dog' => 'woof'],
    headers: ['useful-header' => 'interesting-value'],
    body: ['hello' => 'world']
);
```

The developer substitutes the real path, query values, headers and body, then deletes the separate HTTP code and the duplicated credential handling.